Local JSON files take the place of network calls for the mock command-line tools in Anthropic's Claude Managed Agents example data, and tests are run through plain `python3 -c` invocations. That keeps the material offline and means nothing in it phones home. The single exception is Part 3 of the notebook paired with `agent_log_review/`, where the review of agent sessions calls a model. The directory in question is `managed_agents/example_data/` in the claude-cookbooks GitHub repository.